Every failed call in a newsletter platform's setup script prints "check your bucket details," even when the details are fine. The developer wants messages that tell the on-call engineer what actually blocked the registration.

The script registers an Amazon S3 bucket through the Admin API as an External Storage, Anthropic's record of the bucket, for customer-owned storage in Enterprise Frontier Safeguards (EFS, in beta). Two possible refusals concern the organization rather than the bucket.

In the first, the organization is able to make these requests, but Anthropic hasn't approved it to use customer-owned storage. The response says to contact the Anthropic account team, and the script should pass that on. In the second, `error.details.error_code` is `organization_not_eligible`, which means that customer-owned storage isn't available to the organization. These aren't the only causes: a bucket that is already registered is refused too.